An organization under Legacy ZDR or EFS ZDR (Zero Data Retention arrangements) should know that the default configuration of Claude Platform web fetch versions from `web_fetch_20260209` onward is not eligible. The cause is dynamic filtering, in which Claude runs code over retrieved pages. The tool itself is ZDR eligible, subject to restrictions on Covered Models, and returns what it fetched in the API response; publishers may still keep fetched URLs and request metadata according to their policies. Filtering is disabled by adding one field to the tool definition:

```json
{"type": "web_fetch_20260209", "name": "web_fetch", "allowed_callers": ["direct"]}
```